**Worked example: a lot price moving through the supplier-quote-request skill**

Suppose a supplier answers a quote package with the line "$410 for 200" and gives no per-piece price. Claude for Manufacturing's supplier-quote-request skill prescribes how Claude treats that line at each stage.

*Recording it.* The words go into the `as_quoted` field of the supplier bid record, and `unit_price` remains null. Claude does not divide the lot price to fill that field, because such division is the normalising work that the mandated bid format was meant to remove. Had the supplier also built tooling into its piece price, the record would show the following rather than a tooling price of zero:

```
tooling_in_unit_price: true
```

*Classifying it.* Unit price at each break is a mandated field, so a bid without it is `off_format`. Claude then goes through the remaining mandated fields one by one: currency, first article and production lead time from a named event, tooling price or a statement that none is needed, tooling ownership, MOQ (minimum order quantity), validity, and quality clause acceptance. Every one not supplied is named in `fields_missing`.

*Showing it.* The full record is saved, and the reply presents it in a summary table with the supplier, source file, break prices as quoted, and `fields_missing` under that name. The buyer reads the reply, so a record sitting in an unopened file has not been shown, and a raw YAML block is shown but goes unread.

*Comparing it.* Extended price is normally computed as unit price × break quantity. This bid has no unit price at the break, so it reads *not quoted per unit*, with "$410 for 200" beside it. If a divided figure is displayed, it carries the label *derived from a lot price, not quoted* and is not ranked.